`content-type` tells the Claude API the format of a request, and on direct HTTP requests that call Claude it is required with the value `application/json`. Its companion `anthropic-version` is also required and holds an API version, for example `2026-10-21`. Both travel alongside the credential header:

```http
Authorization: Bearer <token>
anthropic-version: 2026-10-21
content-type: application/json
```

Developers who use a client SDK don't write these by hand, since the SDK sends the authentication, version and content-type headers for them.